"Fix the broken build" means nothing without a project to fix. A web agency learned this while testing its Claude agent, which repairs failing builds on client sites: the test file lists twenty instructions, and a teammate sets up a folder by hand before each run.

For an agentic Claude flow, the environment that the agent runs in can be part of the eval input, next to the prompt. It may be a container image, a workspace or a path to a docker image. The agency can package each broken project as a docker image and record its path in the case along with the instruction. Each case then carries everything that the entry point, the script that launches the agent, needs. No set schema is required, so the case follows whatever form of environment that script accepts.